A smart-home voice assistant on Sonnet 5.5 rebuilds its instructions on every request to include the current time, and it gains new tools whenever the user connects a plugin for a lamp or thermostat. The message list is strictly append-only, yet Claude's earlier reasoning keeps getting lost mid-conversation.

Messages are not the only thing that preserved thinking covers. In this Claude API check, each `thinking` block's `signature` also records the top-level `system` prompt and the set of `tools`, and the API requires what is sent later to match. A system prompt re-rendered between requests is therefore an edit, and so is a tool list that grows when a plugin connects. Either one loses the reasoning after that point (`drop_block`) or fails the request (`error`), just as rewriting a message would. The developer should keep the top-level `system` prompt and the tool set unchanged across a conversation's requests.